A school-timetable planner built by Fatima Haddad loads a list of experimental Claude features from an environment variable. When a request fails, her workaround is to remove entries one by one and retry until something succeeds.

The Claude API already says which entry it rejected. If the `anthropic-beta` header carries an invalid beta name, or a beta the organization doesn't have access to, the `400` response's message quotes the offending value in backticks. For a request sent with `invalid-beta-name`, it reads:

```
Unexpected value(s) `invalid-beta-name` for the `anthropic-beta` header. Please consult our documentation at platform.claude.com/docs or try again without the header.
```

Fatima can surface that message instead of looping. It suggests two moves: look up the exact documented name, or try again without the header. The wording is the same for a wrong name and for missing access.